**Q: I've got my Claude Code mod folder set up and I'm wondering where the name and version info goes. Should I drop a file at the top level?**

The manifest belongs inside the `.claude-plugin` directory and is called `plugin.json`. For a mod directory named `gallery`, the path is `gallery/.claude-plugin/plugin.json`. A small working manifest looks like this:

```json
{
  "name": "gallery",
  "version": "0.1.0",
  "description": "Opens a pane that draws one sample",
  "author": { "name": "Your Name" }
}
```

In this example `author` is an object with its own `name` field rather than a plain string. The entry point for the mod's code is named in a separate file, `hooks/hooks.json`.